The enterprise search project in Claude, shown as "Ask Your Org", is enabled by default within Admin settings for every Team and Enterprise plan organization. Being enabled does not make it usable yet. An Owner has to complete the initial setup before other members can work in it. Responsibility is then split: Owners control which apps are connected to the project, and each user must authenticate with those connected apps before using them.